Priya manages operations for a two-person trading partnership and keeps an inventory of every tool connected to Claude. She has recorded the tools for building and testing Hyperliquid trading rules, but her sheet is still six entries short.

The plugin she is cataloguing is Keel, offered in the Claude marketplace for building and backtesting strategies for Hyperliquid crypto perpetual futures (perps). Her missing entries are these six tools from Keel's listing:

```
keel_status
keel_plan_status
keel_ownership_status
keel_doctor
keel_help
keel_feedback
```

Three of the names end in `status`: `keel_status`, `keel_plan_status` and `keel_ownership_status`. The other three are `keel_doctor`, `keel_help` and `keel_feedback`. They appear in the same list as Keel's backtest, strategy, component and library tools. Priya also records a limit that the listing states for the plugin: Claude can't move money, place orders, or run a strategy with real capital.